At the logistics company where Ana administers servers, outbound HTTPS passes through a proxy that inspects traffic and signs it again with the company's own certificate authority (CA). Git on her new runner rejects the certificate, so sessions never get their repository.

Ana is deploying a Claude Code self-hosted environment (public beta on Team and Enterprise plans) with Anthropic-managed git, which sends the clone, fetches and pushes through Anthropic. Git on the runner must trust the private CA, and two approaches work.

She can install the CA in the runner host's system certificate store, and git then trusts it with no variable set. Or she can set `GIT_SSL_CAINFO` in the runner's environment to a PEM file of her CAs:

```bash
GIT_SSL_CAINFO=/etc/ssl/corp-ca.pem
```

The runner's handling of that variable requires Claude Code v2.1.283 or later. Setting `GIT_SSL_NO_VERIFY` doesn't help behind a re-signing proxy.